A mapping company's Python client for Claude Enterprise security results raises an exception on any field value it has not seen in testing. For `comments_status`, the tests only ever saw `not_enabled` and `not_permitted`, the two values the Compliance API's Security posture endpoint returns.

That field says how to read a `null` attestation `comment`, and the schema defines three more values. `available` means comments were read, so `null` indicates none exists or it was saved moments ago. `requires_organization_key` means the key was not created in the organization, as with a parent-organization key; every `comment` is `null` and retrying does not help. `unavailable` means comments could not be read this time; a later request might succeed, though some causes last until the customer acts. More values can be added, and an unknown one reads as `unavailable`:

```python
KNOWN = {"not_permitted", "requires_organization_key", "available", "not_enabled", "unavailable"}
status = body["comments_status"]
if status not in KNOWN:
    status = "unavailable"
```